**Checking pod federation without the SDK**

Before running application code, a developer can see whether Anthropic accepts an EKS pod's projected token for Workload Identity Federation. From a shell in the pod, read the token file, place its contents in `assertion`, add the rule, organization, service account and workspace IDs, and post the JSON to the Claude API's `/v1/oauth/token` endpoint:

```bash
JWT=$(cat "$ANTHROPIC_IDENTITY_TOKEN_FILE")

curl -sS https://api.anthropic.com/v1/oauth/token \
  -H "content-type: application/json" \
  -d @- <<JSON
{
  "grant_type": "urn:ietf:params:oauth:grant-type:jwt-bearer",
  "assertion": "$JWT",
  "federation_rule_id": "$ANTHROPIC_FEDERATION_RULE_ID",
  "organization_id": "$ANTHROPIC_ORGANIZATION_ID",
  "service_account_id": "$ANTHROPIC_SERVICE_ACCOUNT_ID",
  "workspace_id": "$ANTHROPIC_WORKSPACE_ID"
}
JSON
```